Someone holding an OAuth app's ID and secret might expect to write them on adjacent lines of an MCP credential for a Claude Managed Agents vault. The Go SDK's beta types split them. The ID goes straight into `Refresh` as `ClientID`. The secret is part of the token endpoint authentication, a union value assigned to `Refresh`'s `TokenEndpointAuth` field, where the `OfClientSecretPost` variant carries `ClientSecret`.

```go
endpointAuth := anthropic.BetaManagedAgentsMCPOAuthRefreshParamsTokenEndpointAuthUnion{
    OfClientSecretPost: &anthropic.BetaManagedAgentsTokenEndpointAuthPostParam{
        ClientSecret: "abc123...",
    },
}
// In Refresh: ClientID: "1234567890.0987654321", TokenEndpointAuth: endpointAuth
```